RAG, short for retrieval augmented generation, is the technology that lets a Claude project store and access significantly more knowledge than it could before. With RAG mode on, a project's capacity grows by up to 10x, and the quality of Claude's responses is maintained. The feature is offered on the paid Pro, Max, Ultra, Team, and Enterprise plans, and Claude enables it as project knowledge approaches the context window limit.